# Annotated request log: one test job, four decisions

This log follows a coding agent that uses async tools on the Claude Messages API. A slow call first gets a result with `status: "running"`, its outcome follows in a later result, and Claude calls the wait tool when it has nothing else to do.

**Entry 1: empty response.** Claude answers job 12's first running result with nothing, so the application leaves that response out of `messages`. The job finishes. The last `user` message can hold only one result per call, so the running block is replaced:

```json
{
  "role": "user",
  "content": [
    { "type": "tool_result", "tool_use_id": "toolu_01", "content": "Job 12: 227 passed, 1 failed: test_login" }
  ]
}
```

Any other blocks in that message would stay untouched, including a wait call's answer, which records how that wait ended.

**Entry 2: cache effect.** Late results normally sit at the end of `messages` and usually change nothing cached. After an empty or omitted response, one can invalidate the prompt cache from the previous result on. Another exception is a late result sent right after a response that ends at a `compaction` block: invalidation can start at the call's latest result before the block.

**Entry 3: long wait.** Claude starts job 13 and calls the wait tool. A wait longer than the cache's lifetime loses the cache, so before expiry the application repeats the request that Claude answered with the wait call, setting `max_tokens: 0`. Some requests can't use that value.

**Entry 4: JSON arrives early.** Structured outputs are on. With job 14 still in the application's list of running calls, Claude ends its turn with valid JSON. The application treats it as provisional. A schema field reporting whether the work has finished would serve the same purpose.